Three kinds of deletion take session transcripts with them: a scheduled task (the sessions its runs started), a project that a user deletes in the new projects experience (the sessions of its conversation and threads), and a chat (any cloud session Claude started from it). A chat counts whether it is deleted directly or by the organization's custom conversation retention period. The Compliance API remote session endpoints, which serve Claude Enterprise organizations, stop returning such sessions, and the transcripts are not recoverable through the API.